Priya's museum kiosk already displays a short code for visitors to enter on their phones, and now it has to find out whether Zoom has granted access. In Zoom's Device Authorization Flow, the kiosk polls for a token by POSTing to `https://zoom.us/oauth/token` with the grant type `urn:ietf:params:oauth:grant-type:device_code` and the `device_code` it received earlier. The request carries an `Authorization: Basic` header holding base64-encoded `CLIENT_ID:CLIENT_SECRET` and uses the content type `application/x-www-form-urlencoded`. The Zoom plugin's OAuth flows guide (anthropics/knowledge-work-plugins) writes the call this way:

```javascript
const response = await axios.post(
  'https://zoom.us/oauth/token',
  qs.stringify({
    grant_type: 'urn:ietf:params:oauth:grant-type:device_code',
    device_code: device_code
  }),
  {
    headers: {
      'Authorization': `Basic ${Buffer.from(
        `${process.env.ZOOM_CLIENT_ID}:${process.env.ZOOM_CLIENT_SECRET}`
      ).toString('base64')}`,
      'Content-Type': 'application/x-www-form-urlencoded'
    }
  }
);
```

After the visitor approves, a successful response contains `access_token` and `refresh_token`.